# Monitoring code that runs in Claude Cowork's virtual machine

Claude Cowork runs code inside a virtual machine on the user's computer. A virtual machine is a separate, software-defined computer hosted on the physical one, and that separation affects security monitoring. An endpoint detection and response (EDR) sensor is software that watches activity on a device and sends what it detects to a security team. The EDR sensor installed on the computer itself can't see into the virtual machine that Cowork uses, so code running there falls outside its view.

On November 2, 2026, Anthropic announced a beta that addresses this gap: Claude Cowork now supports EDR sensors. Admins can run their organization's EDR sensor inside the virtual machine, which places the sensor in the same environment where Cowork executes code.

The sensor's role in this beta is limited to reporting. When it detects activity inside the virtual machine, it passes that information to the tools the security team already uses. It doesn't block the activity it detects.

Three points summarize the arrangement:

1. **Where the code runs:** in a virtual machine on the user's own computer.
2. **What the computer's own sensor sees there:** nothing, because it can't look into that virtual machine.
3. **What the beta adds:** an EDR sensor running inside the virtual machine, which reports detections to existing security tools without stopping the activity.